**`var()` and Claude's host tokens in MCP App CSS**

`var()` is the CSS function that an MCP App uses to reference a style token from Claude's host client. MCP Apps are interactive interfaces that appear within Claude's conversations, and the host gives them these tokens as CSS custom properties. Inside `var()`, the token name takes a leading double dash, so `color-background-primary` is written `--color-background-primary`:

```css
background: var(--color-background-primary);
border-radius: var(--border-radius-md);
```